Teams reaching Claude through Microsoft Foundry, Claude Platform on AWS, Amazon Bedrock, Amazon Bedrock (bedrock-runtime), or Claude Models on Google Cloud in either its Google managed or Anthropic managed form can clear old tool results and thinking blocks from a growing conversation, as can direct Claude API users. The feature that does so is context editing. On each of these platforms it is accessed through the Messages API and has beta status.